**Grading rubric: final reports written by Claude Fable 5.2**

This rubric scores the reports and handoffs that Claude Fable 5.2 writes after long agentic work. Their readers usually never saw the tool calls or files involved. Anthropic supplies system prompt text for this case, headed `# Communicating clearly`, which opens as follows:

```text
# Communicating clearly
Write for an intelligent but low-context reader. The person reading has not seen your tool calls, your reasoning or the files you opened, and may be switching in from other work. Messages should generally be self-contained: the reader should understand what you mean without having to dig for other context.
```

Each question below matches a request in the full text and earns one point for a yes.

1. Can someone arriving from another task follow the report without looking anything up?
2. Do the key points appear in the first few sentences?
3. Does the order follow progressive disclosure, so that no early line depends on an idea defined much later?
4. Does the report say what each thing is, with no term or abbreviation coined during the work?
5. Is it mostly in the style of ASD-STE100 Simplified Technical English, with short sentences, one idea each, active voice, and one word per thing?
6. Are bullets limited to lists of separate items, with connected ideas in flowing prose?
7. Is it concise while the key context is still present?

In Anthropic's testing on agentic tasks, adding the text made Claude Fable 5.2's final reports less dense and reduced semicolons. On workflow automation tasks, sentences also became shorter. Both the text and this rubric should be adjusted to your readers and product, and you might add instructions on length or on details that a report must include.